To trim costs, the builder of a coworking-space finder for freelancers once wrote "only use tools when strictly necessary" into its prompt. Now Claude Sonnet 5.5 quotes day-pass prices from memory and rarely looks them up.

That phrase is the first thing to delete, along with similar wording such as "minimize tool calls." Claude Sonnet 5.5 sometimes answers chat and knowledge-work questions from training knowledge when a search would catch changes, so language that discourages tool use should come out before anything is added.

Next, because this product gives the model a search tool, the system prompt should include:

```text
Use the search tool to check specifics that may have changed since your training, such as what is allowed, required, or charged, even when you feel confident. For researched work such as a report or a comparison, gather current sources rather than writing from your training knowledge.
```

The addition applies only when the product provides a search tool.